A token counting response on the Claude API says less about dropped thinking blocks than a Messages response does. Dropped blocks, such as those removed under `prefix_mismatch_behavior: "drop_block"` for failing the prefix check, are excluded from the total. The response also has no `input_transformations`. That array appears beside `usage` in a Messages response from a model that supports thinking, when the request sends the beta header `anthropic-beta: thinking-binding-controls-2026-08-01`, and it gives the `type`, `path` and `reason` of each affected block.